**Q: Setting up Claude on Microsoft Foundry, I tried to reuse the advice "just drop `speed` for the fallback." Is that all there is to it on this platform?**

A: Microsoft Foundry needs a different step, because fast mode there has its own model IDs. The fallback's deployment name is what you have to get right. When a request is refused and you send it elsewhere, name a deployment that meets two conditions: it is a deployment of a different model, and it is named without `-fast`. Apply that to every fallback you list. The rule covers client-side fallback, where the SDK's refusal fallback middleware resends the request for you, and it also covers retry code that you write yourself.